**Q: So my little Zoom App works for me, but I want the others in the call to see it, or better yet open it themselves. I also have a help link that should open outside Zoom. What do I call?**

Those are three separate Zoom Apps SDK methods, as listed by the zoom-apps-sdk skill in the partner-built Zoom plugin (anthropics/knowledge-work-plugins). To let the others see it, `shareApp()` shares the app screen with participants. To get them to open it, `sendAppInvitation()` invites users to open your app. For the help link, `openUrl({ url })` opens a URL in an external browser. All three need the `zoomapp:inmeeting` OAuth scope enabled in Zoom Marketplace, and each must appear among the capabilities you pass to `config()`.